`product-legal`, the Claude for Legal plugin for launch review and marketing claims checks, uses three tracker connectors. Linear and Atlassian (Jira) each serve as a launch tracker and handle issue tracking. Asana serves as a launch tracker and handles project tracking. All three connect to the customer's own workspace, according to the connector table in Anthropic's anthropics/claude-for-legal repository.